Anika keeps a small desk lamp that she can control from code. She wants it red while Claude Code works, amber when it needs her, and green when nothing is happening. Her first attempt guessed from the time since the last tool call and was often wrong.

Claude Code 2.1.333 (November 30, 2026) made the guess unnecessary for mods, which are plugin code that listens to Claude Code events. The release added a `session.state` event with three states: busy, waiting and idle. It also put `state` on the result of `$.session.info()`, so a mod can read the state on demand.

Anika hooks `session.state` to change the color and reads `$.session.info()` for the starting value. Existing `*` and `session.*` hooks began hearing this event too, so any wildcard hooks she already had receive it.